# How to check a mod plugin against Claude Code 2.1.333

Mods are extension code that belongs to a Claude Code plugin and uses `$` calls and event hooks. These steps go through an existing plugin after an update to 2.1.333.

1. **Validate it.** The output of `claude plugin validate` now has a `Runs` list of the commands and servers that a plugin's or marketplace's own files name. The JSON form also gives the names that a mod registers, with a mark on calls that may register other names:

   ```bash
   claude plugin validate --json
   ```

2. **Review broad hooks.** Any hook on `*` or `session.*` now hears two new events. One is `session.load`, raised for `/resume`, `/clear`, `/branch` and `/rewind`, which a mod can veto. The other is `session.state`, with the values busy, waiting and idle. A mod can itself resume, clear, branch or rewind between turns with `$.session.load`.

3. **Describe your tools.** Tools registered with `$.tool.register` can have traits: read-only, concurrency-safe, destructive, runs code, a search hint, a when-to-use line and a display title. A `tool.run` answer can include `content`, which gives Claude text and image blocks, and `isEnd`, which ends the turn after the call.

4. **Revisit network calls.** `$.http.fetch` accepts `{ base64 }` request bodies, `timeoutMs` of up to ten minutes and `redirect: "manual"`. To read a response body as it arrives, use `$.http.stream`.

5. **Open `/plugin`.** Its Built-in tab groups the built-in plugins under plain names and shows those that your organization's settings lock on or off. An "Example prompts" switch in `/plugin` turns the empty prompt's "Try …" examples off.